**My Claude Code hook spots a bad edit, but the edit is still in the file. How do I make the hook roll it back?**

A `PostToolUse` hook in Claude Code runs after the edit has happened, so it cannot undo the change. Its job is to report the problem. Have the script write an explanation to stderr and exit with code 2. That exit code puts the message in front of Claude, which can then fix the offending line.

```bash
echo "secure-api-review rule 4: a pii field reaches a log or an error message." >&2
echo "$found" >&2
exit 2
```

In this excerpt from Claude Academy's example hook, `$found` holds the output of a policy check script, and the first line names the rule that the edit broke.